**Q: I'm trimming our Claude Code allowlist. What are `bridge.claudeusercontent.com` and `*.frame.claudeusercontent.com` for, and can either go?**

They serve unrelated features. `bridge.claudeusercontent.com` is the WebSocket bridge for the Claude in Chrome extension.

`*.frame.claudeusercontent.com` handles artifact content reads: the Claude Code CLI fetches an artifact's files from it when Claude opens one. You need this host only when the Artifact tool is available for your account. Turning the tool off drops the requirement, either with the setting `"enableArtifact": false` or with an environment variable set before launch:

```bash
export CLAUDE_CODE_DISABLE_ARTIFACT=1
```